**A removed repository reappears as read-only on a Claude Tag Bundle**

You drop a repository from a Bundle's write access list, and the next read shows it among the read-only entries. The cause is a double grant: claude.ai lets a person give one repository write access and read-only access at once, and your request took away only the first. Removing both takes a request that includes `repositories` and `read_only_repositories`, with neither naming the repository. That request is Update Bundle Repositories in the beta Claude Tag API for Claude Enterprise organizations.